**Q: In "teach" mode, does the legal-clinic plugin hand students a model draft first so they can imitate it?**

No, the order runs the other way. Teach is one of three pedagogy postures a supervising attorney can set with the `build-guide` skill in the legal-clinic plugin (anthropics/claude-for-legal); postures control how much the skill does versus the student. Under teach, the skill doesn't produce work product. Students write the draft, the skill gives Socratic feedback, and it only shows models after two attempts. The `build-guide` skill describes this posture as "Slowest, most pedagogical" and says it is good for seminar-style clinics or when learning is the primary goal.